**Q: `suggestSkills` in next-steps is on by default, yes? What does it change?**

Yes, `suggestSkills` defaults to `true` in the next-steps plugin from anthropics/claude-plugins-community. The option tells the suggester which skills and slash commands the session has. The suggester here is the fork of the session that next-steps asks for likely next prompts after each turn. The plugin gets the skills and commands from `$.command.list`, including plugin, user and MCP ones with their descriptions. With that information in the fork's question, a suggestion can be written as `/skill arguments`, such as `/code-review high`.